Handling documents and e-signatures for a real estate transaction through Claude is the subject of four tools in one plugin's list. Assigning a document to a task appears as `assign_document_to_transaction_task`, and approval appears as `approve_review_document`. Signature packages appear in `convert_document_to_signature_package` and `create_signature_package`. All four are among the tools shown on claude.com for the BoldTrail BackOffice plugin.